**Member calls in `computer_toolset_20260801`: routing and replying**

A member call is a `tool_use` block in which Claude invokes one of the tools inside the `computer_toolset_20260801` toolset. Its `name` is the member, and it carries `toolset_name`:

```json
{
  "type": "tool_use",
  "id": "toolu_01A9r5kQm2LxWc7vT3nZ4bJs",
  "name": "left_click",
  "toolset_name": "computer",
  "input": { "coordinate": [500, 300] }
}
```

The agent loop dispatches on those two values together. The `action` field is gone from `input`, while fields like `coordinate` are unchanged. Each `tool_result` that answers a member call repeats `"toolset_name": "computer"` and may contain only `text` and `image` content.